To receive live media from a Zoom meeting through Realtime Media Streams (RTMS), a developer uses a General App and reads `meeting_uuid` from the webhook payload to identify the meeting. The partner-built Zoom plugin's `zoom-rtms` skill names a pair of webhook events for this product: the start event is `meeting.rtms_started`, and the stop event is `meeting.rtms_stopped`.